**Quick check: `/v1/environments` in Claude Managed Agents. Same ZDR and HIPAA status as the other endpoints, or different?**

Same. The data-handling rules for Claude Managed Agents (beta) apply to three endpoints together:

- `/v1/agents`
- `/v1/sessions`
- `/v1/environments`

None of them is eligible for HIPAA, a rule that extends to every Managed Agents sub-feature. None is eligible for zero data retention (ZDR) either, with one exception: self-hosted Managed Agents under Legacy ZDR. That exception is stated for ZDR only.

Also note how session data behaves. Sessions are stateful resources, and their transcripts remain stored until you delete them.